**Q: Claude Design just generated a design system from our files. How can I tell whether it really got our brand right before other people use it?**

Create a test project in Claude Design (claude.ai/design) and check whether the output matches your brand. The design system is the set of colors, typography, components, and layout patterns Claude extracted from your uploads, and a test project shows it in use. Try prompts like these, filling in the brackets:

```
Create a landing page for [your product].
Design a dashboard showing [relevant metrics].
Make a one-pager about [a topic your team commonly presents on].
```

If the results miss, upload additional or different assets. Design systems are in beta on Pro, Max, Team, and Enterprise plans.